Anthropic's August 20, 2025 announcement of premium seats for Claude Team and Enterprise plans gave two example workflows for developers. In the first, a developer researches an unfamiliar framework through interactive chats with Claude, then implements production-ready code with Claude Code, the coding agent, in the terminal. In the second, a developer explores architectural approaches and evaluates trade-offs in Claude conversations, then switches to Claude Code to build the chosen architecture.